**Q: As far as I know, a Claude Code hook can only refuse a risky command. Is there anything less blunt?**

Refusing is one of two options. A PreToolUse hook, which runs before a tool call, can block or redact. Blocking means returning `permissionDecision: "deny"`, and the call never happens. Redacting means returning `ask` or `allow` with `updatedInput`, which rewrites the call so that it still goes ahead.

Suppose Claude prepares a Bash command containing a key that starts with `sk_live_`. A blocking hook stops the whole command. A redacting hook replaces the key with `REDACTED`, and the command runs without the secret: after your approval with `ask`, or without a prompt with `allow`. Since a hook is deterministic code, it can enforce either behavior every single time. Remember that `updatedInput` replaces the whole input object, so include the unchanged fields.